**Briefing: Jam in the Claude Marketplace**

Jam is listed in the Claude Marketplace at claude.com/marketplace/plugins/jam. Its stated purpose is short: "Record screen and collect automatic context for issues." The listing offers an "Add to Claude" button, which is how a user adds Jam.

The listing centers on Jam's MCP, the link that carries Jam recordings into developer tools. In Jam's own words, it is "the fast lane between Jam recordings and your dev tools." The workflow it describes begins with a Jam link, which the user drops into one of four named destinations: VS Code, Cursor, Windsurf or Claude. The whole recording then arrives pre-packaged, and the listing names four kinds of content in that package: video, console, network and logs.

Three manual chores are presented as unnecessary once the recording travels this way. According to the listing, a developer does not have to type out reproduction steps (the sequence of actions that makes an issue happen again) by hand, copy and paste stack traces, or share a screen. The claimed result has two parts, one for the software and one for the person: the developer's tools get instant context, and the developer stays in flow. These benefits are the Jam listing's own description of what its MCP provides.